Halfway through a test suite, 120 of 228 tests have run and `test_login` has failed. An application can report this to Claude before the suite ends by sending the following block for the earlier call `toolu_01`:

```json
{
  "type": "tool_result",
  "tool_use_id": "toolu_01",
  "content": "Job 12: 120 of 228 tests done so far. FAILED test_login",
  "status": "running"
}
```

The words "so far" and the `"running"` status both signal unfinished work. This is the shape of a progress update in async tools, the Claude Messages API feature for answering a slow tool call right away and delivering its results later.